Slack messages, emails or documents that a connector handed to Claude during a task are readable by the people who receive a link to that session. The same goes for web pages Claude read, screenshots it captured, and GitHub search results, which may come from private repositories the reader has no access to. All of this outside material travels with a shared Claude Code session, in both cloud and Remote Control sessions.